Noor, a platform engineer at a logistics firm, is writing an onboarding checklist for teammates who will call Claude through the company's AWS account. Her draft opens with "authenticate and create a client", and the first new hire to follow it got stuck because nothing was installed on his laptop yet.

For Claude through Amazon Bedrock, two setup steps come earlier:

1. Install and configure the AWS CLI, the command-line tool for AWS.
2. Install an SDK.

Authentication and client creation follow those steps, so they belong further down Noor's list. This order is recorded in the evaluation log of the Claude Cookbook guide "Retrieval augmented generation", published July 2, 2024 and based on the Claude documentation of that time. In that log, an answer that jumped straight to authentication and client creation was marked incorrect for leaving out the AWS CLI step.